**My prompt has worked for ages. Why revisit it?**

*Our system prompt has survived several Claude model changes and nothing is visibly broken. Isn't "don't touch what works" the safe policy?*

Surviving several model changes is the reason to look. Every Claude model generation reacts to prompts in its own way, so over time a prompt collects wording that was aimed at a model you have since stopped using. That leftover text stays in place until someone checks for it.

Audit the prompt against the Claude model you run today, then repeat the audit each time you switch models. On Claude Platform this counts as a free win, meaning it cuts spend without giving up quality.